**`system_block_rerendered` and `system_blocks_stripped`**

Both patterns concern mid-conversation `role: "system"` messages on the Claude API. `system_block_rerendered` means one such message was re-rendered in place. `system_blocks_stripped` means several were dropped, for example when a sub-agent transcript is replayed without them. Either edit fails the preserved thinking prefix check, which requires the conversation before a replayed `thinking` block to be unchanged. The usual cause is a transcript store that does not keep system messages. Persist them with the transcript and replay them verbatim.